The MCP Apps security model workstream aims to formalize that model and to extend sandboxing and permissions. MCP Apps is the official extension for interactive user interfaces over the Model Context Protocol (MCP), and this work belongs to the MCP Apps Working Group. The group's charter (initial version 2026-05-21) records the workstream as In Progress and names @idosal as its only champion.